# How to Add a Custom UI State Type to the email-agent Demo

These steps follow the UI State and Components Specification, the design document of the email-agent demo in `anthropics/claude-agent-sdk-demos`. UI state there is persistent, structured application data, and a template is the TypeScript file that describes one kind of it. Extensibility, meaning that users can easily create their own state types and components, is one of six design goals. The others are separation of concerns, persistence across sessions, reusability, real-time updates, and type safety by way of TypeScript generics and schemas.

1. **Create the file.** Templates live in `agent/custom_scripts/ui-states/`, under names such as `financial-dashboard.ts`, `package-tracker.ts` and `task-board.ts`. UI state logs go to `agent/custom_scripts/.logs/ui-states/{date}.jsonl`.
2. **Describe the data.** Import `UIStateTemplate` from `'../types'` and write an interface for the state.
3. **Export `config`.** Fill in `id`, `name`, `description` and `initialState`, which is the value used when the state is created.

```typescript
import { UIStateTemplate } from '../types';

interface TaskBoardState {
  tasks: Array<{ id: string; title: string }>;
}

export const config: UIStateTemplate<TaskBoardState> = {
  id: "task_board",
  name: "Task Board",
  description: "Tracks open tasks",
  initialState: { tasks: [] }
};
```

4. **Leave scope out of the template.** Each state instance has its own unique state ID, such as `"financial_dashboard"` or `"task_board:session123"`, and its data is a strongly typed object that matches the template's type. An ID may end in a scope suffix like `:global` or `:session:{id}` when one is needed. That choice is made at runtime by actions and listeners, so the template above keeps the plain `id` of `"task_board"`.